**Can our deploy job lock Claude Tag when it finishes and unlock it when it starts?** *I want to flip read-only mode around each release via the API.*

No. The Claude Tag API (beta, Claude Enterprise organizations only) has no endpoint that reads or changes Claude Tag read-only mode, so a pipeline can't enable it, disable it or check it. An organization owner does all three with the **API / Terraform read-only mode** setting, found on the **Advanced** tab of Claude Tag's **Slack** page in claude.ai:

https://claude.ai/admin-settings/claude-tag/channels/slack?scopeTab=advanced

Your job also has no need to unlock anything for its API calls. The mode limits manual changes by people, and every endpoint responds the same way whether it is on or off.